**Q: What does the fsi-strip-profile skill actually produce?**

It creates strip profiles, which are company profiles used in investment banking. The skill belongs to the investment-banking plugin in Anthropic's GitHub repository anthropics/financial-services, and its profiles are meant for pitch books, deal materials and client presentations. A run generates between 1 and 4 information-dense slides. Those slides use quadrant layouts, in which a page is divided into four content areas, together with charts and tables to present the company's story and numbers.